**Worked example: quoting a new job with Claude for Manufacturing**

An estimator receives a customer's request for a price on new work. The shop uses Claude for Manufacturing, the plugin Anthropic launched on November 12, 2026. Anthropic's case for the plugin is that manufacturing teams can spend much of the day gathering information, and it pointed to a 2025 survey by the Manufacturing Leadership Council where 79% of manufacturers reported entering data manually.

**Reading the request.** The estimator asks Claude to read what the customer sent and list what's missing.

**Comparing costs.** Claude compares costs on similar jobs. If the shop runs Oracle NetSuite, the plugin's connector to that system lets Claude pull actual orders, inventory, production steps and job costs, so the new work is priced against real records.

**An alternative path.** Suppose instead that the shop keeps its records in a system with no connector. The plugin can still be used. The shop saves regular exports from that system to Microsoft 365, and Claude drafts the quote from those files. The same method works for compiling a production report.

**Drafting.** Claude writes the quote for release.

**Review.** The plugin's skills, which run processes such as this one, are built to end with a user's review before work reaches a customer or supplier. Here the estimator checks the quote and releases it. Claude can link figures and claims back to the underlying data and documents to support that check.